**Walk me through reads and writes over three chat turns?**

*I'm mentoring a junior dev and want a concrete trace of Claude's automatic prompt caching.*

Assume every Messages API request carries a top-level `cache_control` field, so the breakpoint lands on the last cacheable block. User(n) and Asst(n) are the nth user and assistant messages.

| Request | Ends at | Read from cache | Written to cache |
| --- | --- | --- | --- |
| 1 | User(2) | Nothing | Everything: System, User(1), Asst(1), User(2) |
| 2 | User(3) | System through User(2) | Asst(2) and User(3) |
| 3 | User(4) | System through User(3) | Asst(3) and User(4) |

From the second request on, each call reads what the previous one cached and writes only the latest assistant reply plus the new user message. Follow-ups have to start within the cache lifetime, 5 minutes by default.